**I assumed the Cloudinary plugin for Claude was just one MCP server for uploading files. Is that right?**

No, it connects five MCP servers, and uploading is only part of what they cover. The five areas are asset management, environment configuration, structured metadata, AI-powered image and video analysis, and automated media workflows, which Cloudinary calls Mediaflows. So besides managing the assets in your Cloudinary account, the plugin reaches environment settings, metadata, analysis of images and videos, and automation. The plugin is listed in the Claude plugin marketplace on claude.com.